A plant nursery's developer is writing a handoff note to the operations director, who holds the Owner role in claude.ai and will finish connecting a greenhouse-stock server. The server is already routed through the company's Claude Enterprise MCP (Model Context Protocol) tunnel.

For the standard custom connector setup, the note needs the connector URL, the authentication settings to choose, and the OAuth client ID if there is one. The director then works through these steps:

1. Open **Organization settings > Connectors** and click **Add** or **Add connector**.
2. Select the custom connector option, and pick **Web** if the dialog asks for a type.
3. Enter the URL, check or enter the name, and choose the authentication settings.
4. Leave **Tunnel OAuth configuration** off and click **Add**.

An authorization server that is internal, or whose source-IP allowlist blocks Anthropic, can call for different steps.